Finding the right object for a task in the Zoom Video SDK for Web means following its layers. Media operations belong to a `Stream`, and capabilities such as chat or recording belong to separate feature clients. Both hang off one shared, singleton `VideoClient`, which in turn comes under the top-level `ZoomVideo` module. This layered picture is laid out in the web API reference of the video-sdk skill inside the Zoom plugin, a partner-built plugin for Claude kept in the knowledge-work-plugins repository that Anthropic publishes on GitHub.